Web application firewalls from many vendors can act on HTTP headers: Wallarm, Akamai, ModSecurity, Barracuda WAF, Imperva WAF, FortiWeb, F5 Advanced WAF, Azure WAF, AWS WAF and Cloudflare WAF. Authorization products can too, among them Istio/Envoy, Apache APISIX, NGINX, Azure API Gateway, Google Cloud Apigee, AWS API Gateway, Tyk and Kong. Both lists come from SEP-2243, the Model Context Protocol proposal created 2026-02-04 that exposes request fields as headers on Streamable HTTP so network infrastructure can process traffic without parsing the body. For binding requirements, the current MCP specification takes precedence over this finalized design record.